Automation that relies on computer use needs more than a new model name when it upgrades Haiku versions. On Google Cloud and on the Claude API, Claude Haiku 5.5 requires a specific toolset for computer use, and integrations built for Claude Haiku 4.5 break until they adopt it. The toolset to switch to is `computer_toolset_20260801`.